# Memories and memory versions in the Anthropic Rust SDK

The Anthropic Rust SDK (anthropic-sdk-rust) reaches the contents of a memory store through two beta clients. One handles the memories inside the store, and the other handles memory versions. Each method takes a single params value, and awaiting the call returns the type named here.

## Memories

`client.beta().memory_stores().memories()` has five methods: `create`, `retrieve`, `update`, `list` and `delete`. Two of them address the collection at `/v1/memory_stores/{memory_store_id}/memories`. `create(MemoryCreateParams)` sends `POST` there and returns a `BetaManagedAgentsMemory`. `list(MemoryListParams)` sends `GET` and returns `Page<BetaManagedAgentsMemoryListItem>`, so a listing holds a different item type from the one that `create` produces.

The other three address one memory at `/v1/memory_stores/{memory_store_id}/memories/{memory_id}`. `retrieve(MemoryRetrieveParams)` uses `GET` and `update(MemoryUpdateParams)` uses `POST`, and both return `BetaManagedAgentsMemory`. `delete(MemoryDeleteParams)` uses `DELETE` and returns `BetaManagedAgentsDeletedMemory`.

## Memory versions

`client.beta().memory_stores().memory_versions()` is narrower. It has three methods and no create, update or delete.

| Method | Endpoint | Returns |
| --- | --- | --- |
| `retrieve(MemoryVersionRetrieveParams)` | `GET /v1/memory_stores/{memory_store_id}/memory_versions/{memory_version_id}` | `BetaManagedAgentsMemoryVersion` |
| `list(MemoryVersionListParams)` | `GET /v1/memory_stores/{memory_store_id}/memory_versions` | `Page<BetaManagedAgentsMemoryVersion>` |
| `redact(MemoryVersionRedactParams)` | `POST /v1/memory_stores/{memory_store_id}/memory_versions/{memory_version_id}/redact` | `BetaManagedAgentsMemoryVersion` |

The version paths sit directly under the store and contain no `memory_id`. A version listing pages over `BetaManagedAgentsMemoryVersion`, the same type that `retrieve` and `redact` return, whereas the memories listing has its own item type. `redact` is the only `POST` call on the versions client.